A spreadsheet-export agent for a wholesale florist writes tab-separated rows with shell commands during a local trial. In the resulting files, the columns run together because the tabs are gone.

The cause is completion in the shell behind the worker's `bash` tool. On a local worker for a self-hosted Claude Managed Agents server, completion consumes each tab character in a command unless it is turned off. The `INPUTRC` variable points the shell to a file that turns it off:

```bash
mkdir -p "$HOME/cma-workspace" "$HOME/.config/cma"
cat > "$HOME/.config/cma/worker.inputrc" <<'EOF'
$include /etc/inputrc
set disable-completion on
EOF
histchars= HISTFILE=/dev/null INPUTRC="$HOME/.config/cma/worker.inputrc" \
  ant beta:worker poll --workdir "$HOME/cma-workspace"
```

Location matters. The file goes in `$HOME/.config/cma`, outside the directory passed to `--workdir`, because the agent's file tools could rewrite it in the working directory. Use a worker started this way for local experiments only.